**Scanning a file from a hook only when a flag is set**

To run a security scan from a Claude Code hook on an opt-in basis, a script needs a check for the flag file, a read of the hook input, an extraction of the file path and the scan itself.

```bash
FLAG_FILE="$CLAUDE_PROJECT_DIR/.enable-security-scan"
if [ ! -f "$FLAG_FILE" ]; then exit 0; fi

# Flag present, run validation
input=$(cat)
file_path=$(echo "$input" | jq -r '.tool_input.file_path')

# Run security scan
security-scanner "$file_path"
```

The input is not even read when the flag is absent, because the exit comes first. Here `security-scanner` is an example command. These lines follow the sample for the Temporarily Active Hooks pattern in the hook-development reference of Anthropic's plugin-dev toolkit.